**Linked billing prerequisites**

Linked billing, the Claude API beta that bills requests to a customer's Claude organization, has three prerequisites for building its flow:

1. An OAuth app that has client authentication, an operator service account (the identity that the back end sends requests as) and a default workspace.
2. A test customer, which is a second Claude organization belonging to the developer.
3. A test user, a person who approves the app on behalf of the test customer's organization.